**Value shapes in a `BetaComplianceReviewNotice` example**

A `BetaComplianceReviewNotice`, returned by the beta Compliance endpoint Get Review Notice of the Claude API, is a message from Anthropic to an organization. Its example response shows `type` set to `"compliance_review_notice"` and `case_ids` as an array of strings. The `kind` field is an object with its own `type`, and both `created_at` and `respond_by` are timestamps. An excerpt:

```json
{
  "case_ids": [
    "string"
  ],
  "created_at": "2019-12-27T18:11:19.117Z",
  "kind": {
    "type": "response_requested"
  },
  "respond_by": "2019-12-27T18:11:19.117Z",
  "type": "compliance_review_notice"
}
```